# How `toolPolicy` reaches plugins and hooks in Claude Desktop on 3P

Each entry in the `managedMcpServers` key of Claude Desktop on 3P (third-party) can carry a `toolPolicy`, an object that maps tool names to an approval value: `allow`, `ask` or `blocked`. The policy matters for plugins too, because a plugin's own code can call tools. On third-party, "Always ask" and "Blocked" stop those calls, except calls to SSH hosts. A tool that is set to `allow`, or that is not listed, can be called by plugin code with no approval, although some built-in write tools ask by default.

Hooks need separate attention and may require "Always allow". A `blocked` value can stop a hook, and in SSH sessions every setting other than `allow` by exact name can. Stopping a hook does not stop the action that it guards, which can still run.

The policy also applies to a plugin's server whose URL or name matches the entry. Such a server obeys the entry rather than `orgPluginSettings`, even if the entry has no `toolPolicy` at all. Two limits apply: a built-in entry (one that sets `server`) takes over only when it has a `toolPolicy`, and a local entry only where it has a `command`.

For a server that only a plugin provides, the administrator writes an entry with the `policy-only` transport:

```json
{
  "name": "plugin-server-name",
  "transport": "policy-only",
  "toolPolicy": { "read_*": "allow", "delete_*": "blocked" }
}
```

Some plugin servers are run by Claude Code. On those, `allow` is honored only from a `policy-only` entry or from `orgPluginSettings`, and Claude Code managed settings usually take precedence without `parentSettingsBehavior: merge`. No value stops hooks there or to SSH hosts.